**`tunnel_domain` in the MCP tunnel proxy config**

`tunnel_domain` is a required field in `config/mcp-proxy.yaml`, the configuration file for the proxy container in a Docker Compose deployment of MCP tunnels on Claude Platform (research preview). The proxy strips this domain suffix from each incoming hostname and then looks up the remaining subdomain in `routes`, the map of subdomains to upstream URLs. Both the programmatic-access install and the manual install require it. In this excerpt, the shell fills in `${TUNNEL_DOMAIN}` when the file is written:

```yaml
tunnel_domain: ${TUNNEL_DOMAIN}
routes:
  echo: http://hello-mcp:9000
```